**`BetaManagedAgentsExecutionIdentityParams`**

`BetaManagedAgentsExecutionIdentityParams` specifies an agent's execution identity in the beta Claude Managed Agents API. The execution identity is the execution principal for runs of that agent. It takes one of two forms, `service_account` or `aws_role`, and `service_account` is the default. The type is a union of two parameter types, one for each form.

```
BetaManagedAgentsExecutionIdentityParams =
  BetaManagedAgentsAWSRoleExecutionIdentityParams
  or BetaManagedAgentsServiceAccountExecutionIdentityParams
```